**How to revise a manuscript figure in Claude Science**

Claude Science is Anthropic's research app for scientific workflows, figure generation and scientific writing among them. These steps cover changing a result and keeping a record of the change.

1. **View the material in the app.** Live LaTeX and Markdown are available for manuscript editing, alongside PDFs, notebooks, spreadsheets and interactive HTML. Built-in scientific renderers natively show small molecules, genome tracks, multiple sequence alignments, DNA sequences and protein structures.

2. **Say what should change.** Click on the figure to leave an annotation, or make the request in plain language. Typical requests include making an axis log scale and running the analysis again without the outliers.

3. **Expect an edit, not a remake.** The agent reads the exact code that produced the artifact and changes it surgically. It does not regenerate an approximate lookalike.

4. **Fork when two approaches compete.** A session can be forked from any point. The two approaches are then explored in parallel, and the original thread is not lost.

5. **Check the history.** Every version is saved with provenance intact. Claude Science treats a figure, table, report or notebook as a first-class object, and each one carries four layers of history:
   - a description of what was done, readable by a person
   - the exact reproducible code behind it
   - the conversation itself and the reasoning that led to the result
   - a snapshot of all packages used, with their versions